To embed a Zoom meeting at the most basic level, an app needs an endpoint that supplies the signature and frontend code that performs the join. That join goes through either `ZoomMtg` (Web Client View) or `ZoomMtgEmbedded` (Web Component View). The partner-built Zoom plugin in Anthropic's knowledge-work-plugins repository sets this pair, in its Meeting SDK preflight runbook, as the requirement for a Zoom Meeting SDK MVP.